**Q: I keep asking Claude to install dependencies at the start of each cloud session. Can that be automated? And will it rerun when I come back to a session?**

It can be automated with a setup script. In Claude Code cloud sessions and in Claude Desktop, you can add a script that runs ahead of every new cloud session. Typical jobs for it are installing dependencies, configuring settings and setting environment variables. As for your second question, the answer is no: the script is skipped when you resume a session. It fires only for new cloud sessions, so don't rely on it for work that has to happen each time you return to an existing one.